A fault can survive a prompt revision. A booking app on Claude Platform might stop receiving Markdown from Claude once the prompt says the reply is a text, yet still get `[phone number]` because the number was never supplied. The remedy is the same for a first flawed reply and for a lingering one: work out what a newcomer would still need to ask, and put the answer in the prompt. Troubleshooting comes down to finding the question the prompt leaves open.